Searching for flights with live prices, checking open seats and tracking fares from Claude are covered by one plugin whose tool list includes ten flight and seat entries. For seats there are `seat_availability` and `track_seats`. The flight side has `search_flights`, `search_return_flights`, `flight_lookup`, `route_airlines`, `price_calendar`, `track_flight`, `add_flight_bucket_list` and `booking_options`. All ten are tools of the SlickTrip plugin in the Claude marketplace.